`actor.type` and an open-ended view of `control`, `action` and `status` keep Security posture detection rules working over time, because new values can appear in these Compliance API Activity Feed fields. Use `actor.type` to recognize automatic changes; the value of `actor.service` is not the field to test. When an activity has a `control`, `action` or `status` value that no rule lists, keep it in your security information and event management (SIEM) system, since a new `action` value can record an acceptance.